To find out which matter is currently active in the regulatory-legal plugin of Anthropic's claude-for-legal repository, there is exactly one place to look, because the plugin keeps no separate state file. Running `/regulatory-legal:matter-workspace switch <slug>` changes that one place, and running `/regulatory-legal:matter-workspace none` fills it with `none — practice-level context only`. The place is a line in the practice-level CLAUDE.md, under the heading `## Matter workspaces`, and it begins with `Active matter:`.